**Claude's replies to my shell script often contain code snippets with backslashes and line breaks, and my `grep -o` pattern mangles them. How should I escape the regex?**

Better escaping won't make it reliable. The Claude API returns JSON, and a JSON string may hold any character, so regex tools such as `grep` and `sed` break on quotes, escapes and multi-line content. Code snippets tend to include all three. Switch to `jq`, which parses the JSON and extracts fields by name. With the response body saved in a shell variable called `response`, this prints each text block:

```bash
echo "$response" | jq -r '.content[] | select(.type == "text") | .text'
```

Use `jq` for the other fields too, including `.stop_reason` and `.usage.output_tokens`.